A home buyer begins a mortgage application on her phone, gets stuck, and walks into a branch, where she is asked to start over. The bank's digital product owner wants that to stop.

Omnichannel support, as described in Anthropic's financial services guide to building autonomous AI agents, maintains consistent experiences across all touchpoints. Bedrock's unified API deploys a single Claude agent that preserves context across channels. Three AWS services play a part:

- Amazon Lex for voice
- Amazon Pinpoint for mobile
- AWS AppSync for real-time synchronization

The guide's own illustration matches the product owner's problem: customers can start a mortgage application on mobile and continue with a branch representative, while Claude maintains full context and prepares documentation via Textract. One agent serves every channel, so the context from the phone session is still there at the branch.